The Day AI Connector, listed in the Claude marketplace on claude.com, gives Claude direct access to a user's richly-structured customer data held in Day AI, an AI-Native CRM (customer relationship management system). By the listing's account, this access enables "intelligent automation and decision-making grounded in real customer context." Day AI builds that customer data by transforming emails, chats and meetings into structured CRM data.